**Project ID and region in gateway request paths**

Every request that Claude Code sends to an LLM gateway (your organization's proxy to the model provider) for Google Cloud's Agent Platform has the project ID and the region in its path. The example values `your-gcp-project-id` and `us-east5` therefore have to be swapped for yours. Once your gateway team has named Agent Platform as the provider, set five variables, of which `ANTHROPIC_VERTEX_PROJECT_ID` and `CLOUD_ML_REGION` supply those two path values. In PowerShell:

```powershell
$env:ANTHROPIC_VERTEX_BASE_URL = "https://llm-gateway.example.com/vertex"
$env:ANTHROPIC_VERTEX_PROJECT_ID = "your-gcp-project-id"
$env:CLAUDE_CODE_SKIP_VERTEX_AUTH = "1"
$env:CLAUDE_CODE_USE_VERTEX = "1"
$env:CLOUD_ML_REGION = "us-east5"
```